Lena, an IT administrator, keeps a spreadsheet of the developer tools her company uses. A colleague has started using a Claude Code add-on that scaffolds and checks agent projects, and she needs to fill in the columns for who wrote it and which release it is.

The tool is the Agent SDK Development Plugin, found at `plugins/agent-sdk-dev` in the anthropics/claude-plugins-official GitHub repository. It creates and verifies Claude Agent SDK applications in Python and TypeScript. Its README names the author as Ashwin Bhat of Anthropic (ashwin@anthropic.com) and lists the version as 1.0.1. The `/plugins` folder where it lives holds internal plugins developed and maintained by Anthropic. Lena's row can read: agent-sdk-dev, author Ashwin Bhat, version 1.0.1.